The link-review command in the anthropics/claude-cookbooks repository, stored at `.claude/commands/link-review.md`, declares its permitted tools in an `allowed-tools` field of its frontmatter, the metadata block at the top of the file. The field holds three entries, each a GitHub CLI (`gh`) pull request command run through Bash:

```
allowed-tools: Bash(gh pr comment:*),Bash(gh pr diff:*),Bash(gh pr view:*)
```

These cover `gh pr comment`, `gh pr diff` and `gh pr view`, and no other tool appears in the list.